Halfway through asking Claude to build a site for his dog-walking service, Kwame is asked to sign in to a company he has never registered with. He has no login and wonders whether he should have bought something first.

He has missed no step. The Copy Any Design plugin, which rebuilds the design of a website a user likes as the user's own site, is made by WeInc and needs a WeInc account. A user without one can create it for free at the moment Claude asks them to sign in. Kwame therefore does not have to prepare anything in advance: he creates the account when the prompt appears and continues. WeInc's listing adds that making the copy and publishing it on its weinc.app address is free, so the free account is enough for him to get a site online.